Claude's Skills API is out of beta, and requests to it need no beta header of any kind. This sets it apart from Claude Managed Agents, which is still in beta and relies on headers such as `managed-agents-2026-04-01`. The former Skills header, `skills-2025-10-02`, is still accepted, but a request that includes it gets the old beta response shapes.